Halfway through a move between accounting systems, a café owner named Inès has two ledgers connected. She assumes that adding up both will give the fullest picture of the month.

The month-end-prep skill in Anthropic's Small Business plugin has a rule for this case: "read both, total from one." Claude asks which ledger holds the books being closed and names it in the close packet as the source of record. Every total, and the reconciliation itself, runs against that named ledger.

The second ledger is read only for what it uniquely holds, for example a bank feed that the first one lacks, or a bill register. The skill says never to reconcile against both and never to sum a figure across two, because that double-counts. Inès's part is to say which system holds this month's books.